**Q: For a Zoom Contact Center web app, my understanding is that I configure the SDK first, then read the current engagement, then listen for changes. Have I got the sequence right?**

Yes, and there is a fourth step about state. The Contact Center runbook in the partner-built Zoom plugin, found in Anthropic's knowledge-work-plugins repository, lays out the web app path in this order:

1. Call `zoomSdk.config(...)`.
2. Call `getEngagementContext()` and `getEngagementStatus()`.
3. Subscribe to `onEngagementContextChange` and `onEngagementStatusChange`.
4. Persist state keyed by `engagementId`, the identifier of the engagement.

The last step matters because, as the runbook notes, one instance of the app can receive more than one engagement context.